**`/workflows` in Claude Code**

`/workflows` opens the workflow progress view in Claude Code. The view covers both running and completed workflows, and from it you can watch, pause, resume or save them. It is a different command from `/workflow-authoring`, the skill that loads the reference for writing dynamic workflow scripts.

```
/workflows
```